**related-skills-surfacer: frequency limit**

The related-skills-surfacer skill, which recommends community skills as part of the legal-builder-hub plugin in Anthropic's claude-for-legal repository, has a frequency limit. It tells Claude never to surface the same skill twice. The reasoning it gives is "If the user didn't install it the first time, they saw it and decided no." To keep to this limit, Claude is instructed to track dismissals in the file `references/surfaced.json`.